The banner "Use connect tokens for this tunnel" on a research preview MCP tunnel in Claude Enterprise selects a dedicated leak response, and a **Beta token** shown on the tunnel's page selects the same one. That response has three cases: an exposed Beta token; an exposed Tunnels API key, cluster, host, or Owner's account; and anything else exposed. The cases are not alternatives, so the organization follows each one that applies. The **Beta** badge plays no part in picking between the research preview procedures.